Adspirer Social Ads, the Claude marketplace agent for Meta Ads and TikTok Ads, has users build campaigns by talking to it instead of working in dashboards. The user states an objective, and the agent converts it into structured campaigns, ad sets and ads. The example objective in its listing is "more purchases under a $30 CPA". The agent's work does not end at launch; the listing says it continues afterward.